A ticketing company runs its concert-seating assistant on Microsoft Foundry and is planning a second deployment on Google Cloud. The team wants instructions that expire after one reply and needs to know whether both clouds allow them.

Turn-scoped system messages (`role: "system"` with `clear_at: "next_user_message"`) are in beta on the same models and platforms as other mid-conversation system messages. Those platforms are the Claude API, Amazon Bedrock, Claude Platform on AWS, Claude Models on Google Cloud (Anthropic managed and Google managed) and Microsoft Foundry. On Bedrock's bedrock-runtime, access is through InvokeModel only, not Converse.

The supported models are `claude-fable-5-2`, `claude-mythos-5-2`, `claude-fable-5-1`, `claude-mythos-5-1`, `claude-fable-5`, `claude-mythos-5`, `claude-opus-5-6`, `claude-opus-5-5`, `claude-opus-5`, `claude-sonnet-5-6`, `claude-sonnet-5-5`, `claude-haiku-5-5` and `claude-opus-4-8`. Both deployments qualify on any of them, and requests require the `mid-conversation-system-clear-at-2026-08-21` beta header.